The build-eval run layout, produced by the `/claude-api build-eval` workflow for Claude apps, sorts outcomes by whether they can be scored. `results.jsonl` has one JSON object per case. `traces/<id>_rep<k>.json` contains that case's full conversation. `errors.jsonl` receives one line for each attempt that failed before yielding a scorable output. For every variant, the report prints the error count next to the case count.